# Sample notice to Slack channel owners before Claude Tag Bundle maintenance

**To:** Owners of channels that use the Support tools Bundle
**From:** Workspace administration

On Thursday we will change Support tools through the Claude Tag API, the beta API for Claude Enterprise organizations. Support tools is a Bundle, meaning a named set of access plus instructions that Claude uses wherever the Bundle is attached. Here is what to expect.

**The Bundle's instructions are being rewritten.** There is one copy of that text, so every channel and workspace with Support tools attached gets identical wording. We can't tailor it per team inside the Bundle. Instructions that you set on your own channel are separate from the Bundle's text.

**Sessions in progress won't pick up the rewrite.** Claude receives the new instructions only in sessions that start after we make the update. To review the wording, start a new session.

**Two channels are having the Bundle detached.** Claude Tag will inform the sessions running in those channels that their access changed. Please don't report it as a failure if such a session still appears to have the Bundle's plugins or instructions, because running sessions might keep both.

**Tell us if your channel is shared.** Sharing a Slack channel with another workspace alters which Bundles apply in it. If you have shared your channel, or plan to, reply so that we can review it individually.